`backup_file(file_path, backup_dir)` is an example Python helper for applications that implement the Claude API's text editor tool (`str_replace_based_edit_tool`). It copies a file before an edit. The backup's name joins a fresh `uuid.uuid4()` value to the file's base name, which makes it unique. The function returns the result of `shutil.copy` when the file exists and `None` when it doesn't.

```python
def backup_file(file_path, backup_dir):
    """Create a backup of a file before editing."""
    # Keep backup_dir outside the directories that Claude can edit
    backup_name = f"{uuid.uuid4()}-{os.path.basename(file_path)}"
    if os.path.exists(file_path):
        return shutil.copy(file_path, os.path.join(backup_dir, backup_name))
    return None
```